**Proactive, Explanatory and Learning output styles**

Proactive, Explanatory and Learning are built-in output styles in Claude Code, where an output style supplies instructions placed in the system prompt. According to Anthropic's June 18, 2026 article "Steering Claude Code," they cover the most common needs: autonomy, teaching mode and collaborative coding. Anthropic advises checking these built-in styles before writing a custom one, since using them means there is no style file to maintain.